Thinking blocks from Claude Haiku 5.5 are tied to an account. These are the content blocks of type `thinking` that a response can start with, since adaptive thinking is on by default for this model. A block works in the account that produced it, and it also works in an account linked to that one. In any other account, a Claude Haiku 5.5 thinking block does not work.